**409 Conflict in the Compliance API**

409 Conflict from the Claude Compliance API signals a request that is well-formed and authorized but clashes with the current state of the resource. One example is deleting a classic project while chats remain attached to it. The JSON body sets `error.type` to `invalid_request_error`, a value that 400 Bad Request responses use as well. Because the type is shared, error-handling code should identify a conflict by the HTTP status code 409 and not by `error.type`.